While tidying an admin script, Mei finds a beta header on the call that clears a Plugin's installation setting and wonders whether she can delete the line without breaking anything.

For the Remove Plugin Installation Setting endpoint in the Claude Enterprise Plugins API, the header `anthropic-beta: ce-plugins-2026-09-01` is optional: the server accepts it but does not require it. There is one condition. A request that omits the beta header has to include `anthropic-version`. Mei's trimmed call looks like this:

```bash
curl https://api.anthropic.com/v1/organizations/plugins/$PLUGIN_ID/installation_settings/$TARGET \
    -X DELETE \
    -H 'anthropic-version: 2026-10-21' \
    -H "Authorization: Bearer $ANTHROPIC_API_KEY"
```

She can also leave the beta header where it is, since it is still accepted. The key in either case is an Admin API key with the `write:plugins` scope.